To restore or summarize code and conversation from an earlier point in a Claude Code session, open the rewind menu by pressing `Esc` twice on an empty prompt. Users in vim mode reach this menu from NORMAL mode. The empty prompt matters, because outside vim mode the same double `Esc` clears any text that is sitting in the input. That cleared draft is not lost, since it goes into history and the `Up` arrow brings it back.